**Same name, top level of the token**

A federation rule can test JWT claims by name when a workload exchanges its identity provider's token on Claude Platform. For every key the rule lists, Workload Identity Federation looks at the claim of that same name at the top level of the JWT payload and compares the two. If a rule lists `env` and `project`, check both against the decoded token. These keys are defined in the rule's `claims` map.